**Connecting the Gmail connector**

The Gmail connector is set up in three steps in claude.ai:

1. Open the Connectors directory at claude.ai/customize/connectors.
2. Select **Gmail** to open its page, then select **Connect**, **Connect to Claude** or **Add**, whichever the page shows.
3. Sign in to your Google account and grant the requested permissions.

After sign-in, Gmail appears in your connectors list at claude.ai/customize/connectors/yours, with no **Connect** button. On Team and Enterprise plans, an Owner or Primary Owner must enable Gmail for the organization before it's listed.